**What users compare when Claude Code asks them to trust the gateway**

Sixteen characters appear in the terminal when a person first connects Claude Code to Claude for Government from a given device, along with a request to trust them. To judge the prompt, users need a reference value, which administrators obtain from their Anthropic representative and share at rollout and at every certificate renewal. Differences in colons or in upper versus lower case do not count as a mismatch. Those characters are the beginning of the SHA-256 fingerprint of the gateway's TLS certificate. Claude Code is an early-access offering in Claude for Government.